**List, metadata or transcript?**

For a transcript, a Claude Enterprise organization calls a path ending in `/messages`: `GET /v1/compliance/apps/sessions/local/{session_id}/messages` or `GET /v1/compliance/apps/sessions/remote/{session_id}/messages`. For a list, it calls `GET /v1/compliance/apps/sessions/local` (organization-wide) or `GET /v1/compliance/apps/sessions/remote`. One local session's metadata comes from `GET /v1/compliance/apps/sessions/local/{session_id}`. Every call requires the `read:compliance_user_data` scope. These are the Compliance API session endpoints, whose remote pair launched in beta on August 3, 2026, followed by the local three, also in beta, on August 11, 2026.